`client.Messages.CountTokens` counts tokens in the Anthropic Go SDK (anthropic-sdk-go). Its arguments are a `context.Context` and an `anthropic.MessageCountTokensParams` value. Each call sends POST /v1/messages/count_tokens, and the method returns a pointer to an `anthropic.MessageTokensCount` together with an `error`. It sits in the same `client.Messages` group as the method that creates messages.

```go
// Signature
client.Messages.CountTokens(ctx context.Context, params anthropic.MessageCountTokensParams) (*anthropic.MessageTokensCount, error)
```